Each morning, before players log in, Yuki's fantasy-game backend sends a request that asks for no output. Its only purpose is to load a long lore document into the prompt cache ahead of the first real conversation. After she added a fixed reasoning allowance to her shared request settings for Claude Opus 4.5, that morning request began to return a 400 error.

The morning request is cache pre-warming, done with `max_tokens: 0`. The reasoning allowance is extended thinking: thinking type `"enabled"` with `budget_tokens`. The two can't be combined. With extended thinking, `max_tokens: 0` returns a 400 error on the Claude API, so cache pre-warming isn't possible.

As long as the game's requests use extended thinking on Claude Opus 4.5, Yuki should drop the zero-output step and send only requests whose `max_tokens` is valid for her budget.